**My company may never offer zero data retention to the businesses that use our Claude-based product. A colleague says user profiles come bundled with that agreement, so we'd have to sign it anyway. True?**

Your colleague has the dependency backwards. Creating user profiles and sending their IDs on requests doesn't need the zero data retention (ZDR) terms, so you can do both without ever accepting them, or long before you do. The terms matter when you want to offer ZDR to your end customers in promptable offerings. At that point you must accept them and check which end customers are eligible. User profile IDs on requests are a prerequisite for offering ZDR, though a profile alone doesn't make anyone eligible.